The order in which Anthropic deprecates models does not always match the order in which it retires them. Consider two notices from 2025, with dates that apply to the Claude API and other Anthropic-operated platforms. The earlier notice, dated June 30, 2025, led to a retirement on January 5, 2026. The later one, dated August 13, 2025, led to a retirement on October 28, 2025, more than two months sooner. The first concerned Claude Opus 3 (`claude-3-opus-20240229`). The second covered both Claude Sonnet 3.5 versions, `claude-3-5-sonnet-20240620` and `claude-3-5-sonnet-20241022`.